Following a teammate's instructions, Sofia looked for the Grants page in the Claude Console so she could see what special access her university lab had from Anthropic. The page was not there.

A missing Grants page has two possible causes. The first is that the organization does not have a grant yet: a grant is the program access Anthropic issues to an organization, and it appears only after it is issued. The second is that the person looking is not an organization Admin, since other roles cannot view or manage grants. The remedy is to contact the Anthropic account team or the organization's admin. If Sofia is not an Admin, her lab's admin is the natural person to ask. If she is one, the account team is the contact about the absent grant.